# How to keep your own evidence for the Access Transparency log

Anthropic's Access Transparency transparency log (beta) publishes checkpoints, signed statements that commit to every entry so far. Your own record of what the log said on a particular day is the strongest evidence available to you. The open-source verifier `axt-verify` helps you build that record.

**1. Save checkpoints.** Add `--save FILE` to write the checkpoint a run verified, verbatim. Move the result into storage under your control, daily for example.

**2. Challenge the log later.** Supply an archived checkpoint with `--from FILE`. The log must then produce a consistency proof, which shows append-only growth, from the archive's tree size to the checkpoint it currently serves. This holds months afterward too, and verification fails if the proof does not lead there.

**3. Change flags after a key retires.** A planned rotation leaves earlier keys listed in the verifier key set, so old archives remain verifiable. In `axt-verify`, an archive whose signing key has rotated out goes in through `--from-trusted` in place of `--from`.

**4. Retain the events as well.** Events exported from the Activity Feed can be given to `axt-verify events FILE` at any later date. It proves those copies are still committed under the log's current checkpoint. That command never re-reads the feed, so spotting a change on the feed takes one more step: re-export the same range and compare it with your retained export.

**5. Continue if you leave the feature.** Stopping Access Transparency deletes nothing. The same endpoints keep serving the log, so verify as before. Enabling the feature again continues the same log, and consistency proofs reach across the gap.